Couples chat with a wedding-seating planner for a hundred turns about guests and grudges, then ask for the final chart. The developer intends to run Claude Opus 5.6 at `high` effort and wants to know what to prepare for.

Adaptive thinking, in which Claude decides per request whether and how long to reason, has two patterns that apply.

The first concerns the output limit. At `high` effort and higher, Claude is more likely to use all of `max_tokens`, so that value needs room.

The second concerns conversation length. Thinking for each request tends to drop as a conversation grows, and here the hardest request comes last. A late, hard turn should be steered from the prompt. The app ends the user message that asks for the chart with this line:

```text
Please think hard before responding.
```

That steers the one turn, and the cached prompt stays as it is.